# Questions and answers: starting "AI Fluency for small businesses"

**What is this course, and where is it offered?**
"AI Fluency for small businesses" is available on Claude Academy. Its audience is small business owners who intend to put AI tools to work in their operations.

**What does the course mean by AI Fluency?**
The term refers to an ability: using AI efficiently, effectively, ethically and safely. All four qualities are part of the definition.

**I have never used Claude. Will I be able to follow along?**
Yes. The course expects some learners to be new to Claude, Anthropic's AI assistant, and it supplies clear guidance with each exercise to get them started.

**What will I be asked to think about in the first lesson?**
The lesson ends with a reflection in three parts. One part asks whether your conversation with the AI brought up anything new about your business. Another asks which areas of your operations would gain the most from collaborating with AI. The last asks which values or standards ought to guide how AI is used in your business.

**How should the time that AI saves be used?**
According to the course, efficiency gains are meant to become better customer service and extra time for high-value work.

**What comes after the first lesson?**
The next lesson covers the 4D Framework, the four competencies of Delegation, Description, Discernment and Diligence on which AI Fluency is founded.